To add a custom property to a HubSpot CRM object type, a client posts a `name`, `label`, `type`, `fieldType` and `groupName`, plus `options` if needed. To see which properties already exist, it requests them all for the object type, or it requests one by name to get the full definition with `options[]`. These three operations are part of HubSpot's v3 Properties API, which the HubSpot plugin for @claude in Anthropic's `claude-tag-plugins` repository covers.

```
# create a custom property
POST /crm/v3/properties/{type}
Body: {name, label, type, fieldType, groupName, options?}

# all properties, then one full definition
GET /crm/v3/properties/{type}
GET /crm/v3/properties/{type}/{name}
```